**A starting point when nothing dictates the order**

A writing assistant built on the Claude API feels slow, and neither the request for improvement nor the latency profile says where to begin. The default is to start with levers that target the wait, or the part of it a person sees, while aiming to keep the model's capability intact. Caching, streaming and thinking display fit that description, and together they are called request and display settings. Each one is still checked with an eval.